Priya, a freelance product consultant, has finished signing in to Zoom and now holds two access tokens, one for meetings and recordings and one for documents. She does not know where to put them so that Claude Code can use them.

The partner-built Zoom plugin for Claude passes tokens to its bundled MCP connectors through exported environment variables. Its OAuth setup guide shows these two lines:

```bash
export ZOOM_MCP_ACCESS_TOKEN="YOUR_ACCESS_TOKEN"
export ZOOM_DOCS_MCP_ACCESS_TOKEN="YOUR_DOCS_ACCESS_TOKEN"
```

The first variable serves the main Zoom MCP connector, and the second serves the dedicated Zoom Docs MCP connector. Exporting them is followed by one more step: Priya restarts Claude Code or re-enables the plugin, so that the bundled MCP server restarts with the token.